`oci://us-docker.pkg.dev/anthropic-public-registry/charts/mcp-tunnel` is the address from which Helm pulls Anthropic's chart for MCP tunnels, a research preview on Claude Platform. Both install paths, with and without programmatic access, run the same three commands against it in order: fetch the defaults, render manifests for review after editing them, and install. Every command pins `--version 2.1.0`.

```bash
helm show values \
  oci://us-docker.pkg.dev/anthropic-public-registry/charts/mcp-tunnel \
  --version 2.1.0 > values.yaml

helm template mcp-tunnel \
  oci://us-docker.pkg.dev/anthropic-public-registry/charts/mcp-tunnel \
  --version 2.1.0 \
  -n mcp-tunnel \
  -f values.yaml > rendered.yaml

helm install mcp-tunnel \
  oci://us-docker.pkg.dev/anthropic-public-registry/charts/mcp-tunnel \
  --version 2.1.0 \
  --namespace mcp-tunnel --create-namespace \
  -f values.yaml
```